Late-night downtime has been booked on the calendar of a meal-delivery kitchen: the team intends to bounce its containers after installing a new certificate on the VM that carries Claude's calls to the prep-queue server.

The window can be cancelled. In a Docker Compose deployment of MCP tunnels for Claude Platform (research preview), the proxy, which routes incoming requests to upstream MCP servers, polls the file named in `tls.cert_file` and reloads it automatically. The setting lives in `config/mcp-proxy.yaml`:

```yaml
tls:
  cert_file: /data/tls.crt
  key_file: /data/tls.key
```

This holds however the certificate was renewed. With programmatic access, that is `docker compose run --rm setup renew-cert --output=dir:/data`. Without it, the operator signs a new certificate with the existing CA and replaces `data/tls.crt`. Neither path requires a restart. Rotating the tunnel token is different: it ends with `docker compose up -d cloudflared`.